Moving a Claude API request from Claude Opus 5 to Claude Opus 5.5, Claude Opus 5.6 or Claude Sonnet 5.6 changes the level it runs at when no level is specified: `high` on Claude Opus 5, `medium` on the other three. A Go developer who wants a particular cost-quality level across that move can state it explicitly. The setting is the effort parameter, which the Anthropic Go SDK names `Effort` under `OutputConfig`.